Orchestrator-subagent, the multi-agent pattern in which a lead agent dispatches subtasks to subagents and combines what they return, has a throughput limit that comes from sequential execution. Anthropic's April 2026 article on coordination patterns notes that subagents run one after another unless they are explicitly parallelized. In that case the system incurs multi-agent token costs without the speed benefit.